**Q: My understanding is that everything a user does with a Zoom Team Chat bot, including messages, buttons and forms, arrives as `bot_notification`. Is that so?**

A: Not quite. The Team Chat webhook guide in the Zoom plugin (a partner-built Claude plugin in anthropics/knowledge-work-plugins) lists three separate events for user interaction. `bot_notification` fires when a user messages the bot or uses a slash command. A button click arrives as `interactive_message_actions` instead, and a form submission arrives as `chat_message.submit`. A bot that handles only `bot_notification` would therefore respond to messages and slash commands but would not be acting on clicked buttons or submitted forms, which need their own handling keyed on the webhook's `event` field.